**Q: Simple tagging jobs don't need Claude's most thorough work. Can I make it spend fewer tokens on those without switching models?**

Yes, through the effort setting on Claude Platform. Effort controls how many tokens Claude spends on a response, and it exists for this trade: you give up some thoroughness and gain token efficiency. A tagging job is a reasonable place to favor efficiency, while a difficult analysis is one where you would favor thoroughness.

If a single conversation mixes both kinds of work, per-message effort lets you change the level for later turns. It uses a per-message `output_config` and keeps the prompt cache intact.